A pull request, a written report and a generated artifact have something in common: each is a single result that can be judged as passing or not. Claude Managed Agents (beta, under `client.beta` in the TypeScript SDK) has a dedicated way to start jobs of that shape, and it is the default choice for them. Instead of opening with a `user.message`, the client states the deliverable and its grading criteria in a `user.define_outcome` event. Adding a `user.message` alongside it is the mistake to avoid, because only one of the two belongs in the kickoff.